**Q: I'm brand new to all this. Can I jump straight into AI Fluency for Builders, or is there something I should take first?**

For a deeper understanding, complete AI Fluency: Framework & Foundations before you begin. AI Fluency for Builders, on Claude Academy, builds on that earlier course and adapts it to the builder context, where speed of implementation and the human role in judgment raise their own considerations. The builder course does touch on the foundational AI Fluency concepts, but only lightly. Since you are new and will likely want the fuller grounding, take AI Fluency: Framework & Foundations first and AI Fluency for Builders second.